Three services at a grant-writing startup each carry a pasted reminder telling Claude to read its saved notes first, and the copies have drifted apart. All three use the memory tool on the Claude API, so the reminder can be removed. Whenever that tool appears in a request's `tools`, the API itself adds an instruction to the system prompt. It begins "IMPORTANT: ALWAYS VIEW YOUR MEMORY DIRECTORY BEFORE DOING ANYTHING ELSE." and continues with a "MEMORY PROTOCOL". The application does not have to send any of it.

In Python, this request is enough, with no beta header:

```python
import anthropic

client = anthropic.Anthropic()

message = client.messages.create(
    model="claude-opus-5-6",
    max_tokens=2048,
    messages=[{"role": "user", "content": "Continue the budget narrative."}],
    tools=[{"type": "memory_20250818", "name": "memory"}],
)
```

The startup still needs its own handler, because the tool is client-side and the application runs each file operation Claude requests.